**My state machine expects `attested` after `lapsed`**

*I reset a control to "no attestation" when the Compliance API Activity Feed gives me `lapsed`, then require `attested` next. My dedupe step also drops events where old and new status match. Sound right?*

Both rules will lose data. After a `lapsed` activity, a save with the same value is recorded as `renewed`, not `attested`, so your state machine has to accept `renewed` as the next step.

The dedupe step is a problem because `status` equals `previous_status` on `renewed` and `lapsed` activities of type `org_security_control_attestation_updated`. Matching values are normal there: `renewed` means the Security posture attestation was saved again with the same value, and `lapsed` means it ended automatically. Use `action` to decide what happened.